**CA is ready (`data/ca.crt`, `data/ca.key`). How do I issue the server certificate for a manually provisioned MCP tunnel?**

Write an extension file, create a key and signing request (CSR), then sign it with your CA. For MCP tunnels on Claude Platform (research preview) deployed with Anthropic's Helm chart:

```bash
export TUNNEL_DOMAIN=YOUR_TUNNEL_DOMAIN_HERE

cat > data/tls.ext <<EOF
subjectAltName = DNS:${TUNNEL_DOMAIN},DNS:*.${TUNNEL_DOMAIN}
authorityKeyIdentifier = keyid,issuer
extendedKeyUsage = serverAuth
EOF

openssl req -newkey rsa:2048 -nodes \
  -keyout data/tls.key -out /tmp/server.csr \
  -subj "/CN=${TUNNEL_DOMAIN}"
openssl x509 -req -in /tmp/server.csr \
  -CA data/ca.crt -CAkey data/ca.key -CAcreateserial \
  -out data/tls.crt -days 90 \
  -extfile data/tls.ext
```

You get `data/tls.key` and a 90-day `data/tls.crt`. The extensions come in through `-extfile` on purpose: `-copy_extensions` exists only in OpenSSL 3.0+, while this form also runs on OpenSSL 1.1.x.